MagicSchool, an AI copilot for K-12 educators and students, ran its own A/B testing and found that Claude consistently produced more challenging and creative worksheets, along with more reliable answer keys. Founder Adeel Khan said, "Claude stood out for its accuracy, speed, and ability to understand complex educational concepts." The finding is MagicSchool's own, reported in Anthropic's customer case study, which does not name the Claude model version that was tested.